A developer at a travel booking company asks Claude to write and run a script that lists the organization's plugins. The script succeeds on her laptop, but returns `403` when Claude runs it in its sandbox with the same key.

A `403` from the Plugins API for Claude Enterprise can mean a missing key scope, so she should read `error.details.error_code` first. The value `sandbox_egress_restricted` identifies a different cause: the call originated in a sandbox in which Claude runs code, and that sandbox has restricted network access.

The remedy is to change where the request comes from. She should send the `GET /v1/organizations/plugins` request from outside the sandbox, for example from the laptop where it already works.